**The `axScreenReader` setting**

`axScreenReader` is a Claude Code setting that turns on screen reader mode when its value is `true`. Screen reader mode is opt-in and renders the Claude Code CLI as plain text for people who use a screen reader. The entry to add to the settings is:

```
"axScreenReader": true
```

The same mode can instead be enabled with `claude --ax-screen-reader` or with `CLAUDE_AX_SCREEN_READER=1`.